Trained as a product photographer, Henrik adds flattering quality words to image prompts out of habit. His client now wants an ad that looks like a casual phone selfie, and he asks which words might spoil it.

The QuickDesign skill gives Claude a quality check for UGC edits, meaning edits for ads styled as real creator posts. Before submitting a prompt to `nano-banana-2`, Claude re-reads it and strips these terms:

- "photo-realistic"
- "high-resolution"
- "professional"
- "studio quality"

The skill says they trigger regeneration: `nano-banana-2` renders a new image instead of modifying the uploaded one, and when it regenerates it tends to sharpen the picture, add studio lighting and smooth skin. A line that anchors the look to the selfie, `@Image1`, is what the skill recommends instead:

```
Match the lighting, grain, and casual phone-selfie quality of @Image1 exactly
```